Lukas has finished a patch for Anthropic's Rust library, and he wants his fix to be recorded in the project's list of changes. He is looking for the place to write that note.

A pull request to the Anthropic SDK for Rust (anthropics/anthropic-sdk-rust) should add a changelog entry, and the entry takes the form of a new file in the `.changelog/` directory. The contributing guide gives an example: a file named `.changelog/close-socket.md` that holds a line such as this one.

```
fix(client): close the socket on timeout
```

Both the file name and the line are illustrations. Lukas creates his own new file under `.changelog/`, writes a line that describes his own change, and includes that file in the pull request with his code.